Before deploying Claude Desktop v1.46388.1 to managed devices in a third-party (3P) deployment, administrators were told to confirm that four kinds of source parse: the `managed-settings.json` file, drop-ins, the device-management plist, and the Windows policy registry value. Earlier versions ran sessions without settings they could not read. The 2026-09-04 release blocked sessions on the affected device until someone repaired or removed the bad file or value, with Claude Code identifying which one was at fault. This was the breaking change to unreadable Claude Code managed settings.